An inventory-forecasting service tracks progress by listening for a notice that each piece of work has ended. After a cleanup script removes old jobs, some trackers wait forever, and some removals fail with a 400 error.

Both symptoms come from deleting a Claude Managed Agents (beta) session that has an open workflow run. Such a delete might return a 400 error even when the session is `idle`, the status in which the agent waits for input. It might also succeed, and after a successful delete no `workflow_run` event reports the end of the session's runs. A tracker waiting for that event never receives it.

The script should first send a `user.message` event asking the agent to stop its runs, or wait until each run has ended. Then it deletes the session once it is `idle`. In Python:

```python
client.beta.sessions.delete(session.id)
```

Deletion is permanent.